A community theatre is retiring its old box-office number and wants its announcement texts tied to a new one. Volunteer developer Hana has to find the right group of texts in Zoom Phone, attach the new number and detach the old.

The Zoom Phone API handles this under SMS campaigns. The Phone reference in the Zoom plugin for Claude gives these operations:

```
GET    /phone/sms_campaigns
GET    /phone/sms_campaigns/{smsCampaignId}
POST   /phone/sms_campaigns/{smsCampaignId}/phone_numbers
DELETE /phone/sms_campaigns/{smsCampaignId}/phone_numbers/{phoneNumberId}
```

Hana lists the campaigns with the first call (`listAccountSMSCampaigns`) and reads one with the second (`GetSMSCampaign`). The `POST` assigns a phone number to the campaign (`assignCampaignPhoneNumbers`). The `DELETE` unassigns a number (`unassignCampaignPhoneNumber`), and it names that number by `{phoneNumberId}` in the path, whereas the assigning path ends at `phone_numbers`.